**What moved in credential discovery for PHP and for Ruby**

Each of these two Anthropic SDKs changes something different about credential discovery for Claude API version `2026-10-21`. PHP reorders it, so the active profile on disk, once ahead of the workload identity federation variables, now comes last. Ruby keeps its order but treats an empty key or token variable as unset, and a blank key stops masking what follows. With no credential passed, both take the first found among `ANTHROPIC_API_KEY`, `ANTHROPIC_AUTH_TOKEN`, `ANTHROPIC_PROFILE`, the federation variables, and the active profile.